Sourcegraph, which builds code search and navigation tools for developers, selected Claude for the work of synthesizing and analyzing the large amounts of community feedback it collects. Anthropic's case study gives four reasons for the choice: superior output quality, comprehension, consistency and reliability. Justin Dorfman, the company's Open Source Community Manager, added his own view: "Claude has been an absolute game-changer. It just feels and listens better." The only model version named in the study is Claude 3.5 Sonnet.